A prompt copied out of a data playground should be self-contained when the user brings it back to Claude. For that purpose, the prompt text is supposed to carry schema context, namely the table names and the column types. This instruction to Claude is part of the prompt output guidance in data-explorer, the Playground plugin's template for Claude Code playgrounds about data queries, APIs, pipelines or structured configuration.